**What happens after the embeddings exist**

Having lists of numbers for a user's question and for every document chunk doesn't yet say which chunks are relevant. The pipeline still has to determine which chunks are most similar to the question, and it does so by comparing their text embeddings, the numerical representations of meaning. The Claude Academy course "Building with the Claude API" identifies this comparison as the core of semantic search in retrieval-augmented generation (RAG).